**I'm drafting a short internal write-up on the model we build on, Claude Fable 5. The spec tables give me context size and prices, but nothing on how Anthropic tested it or what it decided about releasing it. Which document has that?**

You want the system card. For this model it is the Claude Fable 5 and Claude Mythos 5 system card, published at https://www.anthropic.com/claude-fable-5-mythos-5-system-card, and it contains the safety evaluations and the deployment decisions for the two models.

A reviewer looking at Claude Mythos 5 would open the same document. Keep the names straight in your write-up, since the models are offered differently: Claude Mythos 5 is for defensive cybersecurity workflows and is limited to organizations verified through Anthropic's verification programs.